"When will each big chunk of work start and end, and can I shift it with the mouse?" A product manager asks this while drafting requirements for an internal planning tool. The roadmap view in Canopy's build plan (`prompts/canopy/BUILD_PLAN.md` in Anthropic's archived repository anthropics/riv2025-long-horizon-coding-agent-demo) describes such a screen for a JIRA-like app.

Epics, the issue type that groups child issues, appear as horizontal bars on a timeline. A bar's length equals the epic's duration, from start to due date. Dragging a bar adjusts its dates, and resizing its ends changes the duration. The timeline zooms by day, week, month or quarter. One limit matters if she needs to see which epic depends on another: the plan marks drawing dependency lines between epics as a future feature.